**Why MCP servers and hooks can run on a different machine in Claude Desktop**

When an MCP server or a hook runs somewhere other than the user's own computer, or when its files and secrets reach a remote machine, the explanation in Claude Desktop is the SSH remote session. In that kind of session, the SSH host runs the Claude Code engine in place of the user's device. An administrator reviewing remote work therefore checks, for each server and hook, whether it runs on the device or on the host.